One hundred items is the largest page that the Claude Admin API serves for Workload Identity Federation (WIF) service accounts, issuers and rules, one item is the smallest, and 20 is used when the request states no size. A rule's workspaces are the exception, since that subresource list comes back complete and unpaginated. For the three paginated lists, the size is chosen with `limit`, as in this Anthropic Python SDK example:

```python
client = anthropic.Anthropic()

service_accounts = client.organization.service_accounts.list(limit=100)
```